The Claude pane in PowerPoint crashed for a sales trainer, and a desktop engineer wants to pinpoint where before escalating. He looks for a full stack trace with an error message.

Claude for M365 diagnostic log records, delivered to a custom OpenTelemetry collector, give a compact version. The `stack_frames` attribute holds at most three frames. Each frame has a function name, a script file or URL, and a line number, and the error message is left out. By default the add-in trims every URL to its scheme, host, port, and path. For a crash, he should find the `pane_crash` record, where `code_position`, `code_positions`, and `react.component_positions` show where an uncaught error happened in the add-in's own script files, each as a file name, line, and column. The `exception.type` attribute, when present, supplies the error's name.